**The samples mention both `ANTHROPIC_IDENTITY_TOKEN_FILE` and `CLIENT_ASSERTION_FILE`. Can they point at the same file?**

Usually not, if your federation rule leaves its audience blank. Such a rule expects `https://api.anthropic.com`, while the client assertion for Linked billing (Claude Platform OAuth, beta) needs exactly one audience, your app's **Expected audience**. Those two usually differ, so request one JWT per audience from your identity provider.

Put the federation JWT in the file named by `ANTHROPIC_IDENTITY_TOKEN_FILE`, which the SDK and CLI read. Put the client assertion for `auth.claude.com` in the file named by `CLIENT_ASSERTION_FILE`, and read it in your own code, as in Python:

```python
import os
from pathlib import Path

assertion_file = Path(os.environ["CLIENT_ASSERTION_FILE"])
client_assertion = assertion_file.read_text().strip()
```